**Calling Claude Managed Agents over raw HTTP with no SDK. What order do the endpoints go in?**

Agent first, session second. Every session references a `/v1/agents` object that was created beforehand, so you can't begin with the session call.

```
POST /v1/agents     # once: model, system, tools, mcp_servers, skills
POST /v1/sessions   # every run: agent: "agent_abc123"
```

The two calls have different frequencies. `POST /v1/agents` happens a single time; store the `agent.id` and `agent.version` it returns. `POST /v1/sessions` happens on each run and points at the stored agent.

Managed Agents is in beta. The SDK adds the beta header automatically, but on raw HTTP you send it yourself on both calls: `anthropic-beta: managed-agents-2026-04-01`.